**Above-grid extension: the admission test**

The above-grid extension holds a Claude model tier that sits outside the model × effort grid of a cost search. A tier is moved there only when the evidence is overdetermined, meaning that both of these hold:

- No projection within the documented error band brings the tier's low-effort cell in under the medium-effort cell of the next tier down.
- No measured or reported token-economy evidence suggests that the tier closes that gap in this workload's regime.

If either condition is unmet, the tier keeps its row in the grid.